When a Claude project gets a new or different value for some tag keys, such as a cost code, or loses its value for others, the Compliance API feed (`GET /v1/compliance/activities`) notes which keys were affected. Keys that lost their value are listed by ID in `removed_claude_project_tag_key_ids`, while keys that were given a value or had it changed appear in `set_claude_project_tag_key_ids`. Both lists are optional, so code should allow for either to be missing. The project is identified in `claude_project_id`, and the activity's type is `claude_project_tags_updated`.